One compatibility table in a library-catalog chatbot's README has a single row labeled "Bedrock." The bot lowers effort once a hard reference question gives way to small talk, and users keep asking which models that row covers.

The row should be two rows. Per-message effort, the Messages API beta (`mid-conversation-output-config-2026-07-01`) that changes effort through an empty `system` message with `output_config.effort`, has a separate model list for each Bedrock offering:

| Platform | Models (beta) |
| --- | --- |
| Amazon Bedrock | Claude Fable 5.1, Mythos 5.1, Opus 5.5 |
| Amazon Bedrock (`bedrock-runtime`) | Claude Fable 5.2, Mythos 5.2, Fable 5.1, Opus 5.6, Opus 5.5, Sonnet 5.6 |

Claude Fable 5.1 and Claude Opus 5.5 are the only two that appear in both. On `bedrock-runtime`, the beta value goes in the body's `anthropic_beta` array.